**Claude Tag: DM or your own channel**

Claude Tag gives you two places to work alone with Claude in Slack: a one-to-one DM and a channel containing only you and Claude. The DM is the right pick for personal tasks that run on your own connections, and for data that shouldn't run through a shared channel connection. Your own channel is the right pick for standing work, and for anything you might later hand off to a teammate or show someone.